**Gone, or only switched off?**

Chloe, a data engineer, notices that the feed of traces into her warehouse has ended. A teammate mentions a cleanup last week, but is unsure what was removed.

Anthropic's Compliance API activity feed can settle it. A telemetry destination is an endpoint registered for the organization to receive telemetry, and the activity `platform_telemetry_destination_deleted` records that one was deleted:

```
GET /v1/compliance/activities?activity_types[]=platform_telemetry_destination_deleted
```

Each result names the destination in `telemetry_destination_id`, a tagged ID such as `"tdst_01HX..."`, and carries an `actor` and an optional `created_at`. The activity has no URL field, so Chloe matches the ID against the earlier `platform_telemetry_destination_created` activity to see the host. A destination disabled automatically after failed deliveries appears under a different type, `platform_telemetry_destination_auto_disabled`. She pages until `has_more` is `false` before concluding that nothing was deleted.